**Quick check from someone who has integrated plenty of REST APIs: I noticed that revealing an MCP tunnel's token in the Claude API seems to use POST even though it sounds like a read. Is that correct, and is rotation also POST?**

That's correct on both counts. The Claude API's organization MCP Tunnels endpoints include two token operations, and each uses POST:

```
POST /v1/organizations/tunnels/{tunnel_id}/reveal_token
POST /v1/organizations/tunnels/{tunnel_id}/rotate_token
```

The first is Reveal Tunnel Token and the second is Rotate Tunnel Token. The paths differ only in the final segment, which is written with an underscore: `reveal_token` or `rotate_token`. In both, `{tunnel_id}` is the ID of the tunnel concerned. The Claude API reference marks both token operations as Deprecated.